**`acme-sonnet`: an example of a model ID that needs a price**

`acme-sonnet` illustrates an added or mapped model ID that doesn't begin with a known model's ID. On a self-hosted Claude Managed Agents server, such an ID needs its own price, because a session can't have a budget while any of its models is unpriced. This entry in the settings file gives it $3 for input and $15 for output per million tokens:

```yaml
pricing:
  models:
    acme-sonnet:
      input: "3"
      output: "15"
```